The service wants its key in a JSON body field, the environment-variable credential was made in the Console, and requests from the Claude Managed Agents session are being rejected. Console credentials default to header-only, so the literal placeholder is reaching the service in place of the secret. There are two ways to repair it. In the Console form, tick body injection. Over the API, `POST` the credential with the body location turned on, written as `{"injection_location": {"body": true}}`.